The Conflict of Interest Policy example text in the clinical trial protocol template of Anthropic's anthropics/healthcare repository ends by assigning responsibility. Study leadership, in conjunction with a National Institutes of Health (NIH) Institute or Center that the writer specifies, "has established policies and procedures for all study group members to disclose all conflicts of interest and will establish a mechanism for the management of all reported dualities of interest." The wording is a guide, to be customized as needed.